Anthropic's webinar page "How Anthropic works with Claude Tag in Slack" gives two measures of the company's own use of @Claude, also called Claude Tag. First, it says Anthropic had run on @Claude in Slack for the past year. Second, it says @Claude was by then opening roughly 65% of Anthropic's pull requests. Both figures are Anthropic's claims about itself as of the time the page was written, and the percentage is approximate.